**Changing the tool set between turns and keeping the cache**

An application on the Claude API sometimes decides partway through a conversation that the available tools should differ: a mode has switched, a resource has become available, or a capability should be revoked. Rewriting `tools` would throw away the prompt cache. On supported models (Claude Opus 5 and Claude Haiku 5.5 among them, Claude Sonnet 5 excluded), a beta header allows tools to come and go with the cached prefix intact. This beta is called mid-conversation tool changes.